**Q: I'm pretty new to Claude, and I cook a lot from recipes I've saved. A friend told me the Instacart plugin is only a store finder, so I'd still have to sort out the shopping on my own. Is she right?**

She has only part of it. Finding nearby stores is one of three things that the Instacart plugin's listing in the Claude marketplace says it does. According to that listing, users can also check product availability and turn meal ideas and recipes into delivered groceries. The listing's exact wording is: "Find nearby stores, check product availability, turn meal ideas and recipes into groceries delivered." For someone who cooks from recipes, the third item is the relevant one, and it covers meal ideas as well as recipes.